A failed advisor consultation in Claude Managed Agents (beta) does not take the agent's turn down with it. The advisor is a model that a session's primary thread can consult mid-turn for strategic guidance, such as planning an approach or reviewing work before finishing. If such a consultation fails, the agent is handed a generic notice in place of the advice and then proceeds with its turn. The failure never becomes a failure of the turn itself.